When sandbox code authenticates with a Claude API access token or some other Claude credential and receives a 404, 403, or 400 from the Claude API, the sandbox's networking may be involved. Those three status codes are what restricted calls return from a Claude Managed Agents (beta) cloud sandbox with `limited` networking, and credentials other than API keys can fail on those calls as well. The next step is to check whether the request is on the list of Claude API calls that fail from limited sandboxes.